**Project sharing in Claude Cowork**

Project sharing is available on Team and Enterprise plans, and Claude Cowork projects are shared just as projects in Claude are. You grant people in your organization "Can view" or "Can edit" access, and you can change or remove it later. Projects on the new version of projects (beta) can't be shared. Group sharing is in beta for Enterprise plans.